If the interface of a Zoom Meeting SDK app on Linux appears but the app still fails to join the meeting, the likely cause lies in the join inputs. The role, the ZAK (used for host start flows when needed) or the password field may be wrong, or the meeting data may be invalid. That mapping of symptom to cause comes from the fast decision tree of the Meeting SDK Linux preflight runbook in the Zoom plugin, kept in Anthropic's knowledge-work-plugins repository.